**Cheaper patches, more unfinished ones**

An e-learning company's Claude API agent fixes accessibility defects in its front-end code. The team has lowered the agent's token allowance each week. The bill keeps falling, but more patches fail their tests, and at the lowest value some replies read as if the agent were declining the work.

This matches how task budgets behave (beta, not on every current model). In Anthropic's coding measurements, pass rate fell a few points as the budget tightened while cost per task fell by a much larger share. The price in pass rate grows as the budget gets tighter, and very tight budgets can produce refusal-like behavior.

Those results are directional, so the team should test budget values on its own eval, starting from the 99th percentile of unbudgeted per-task token spend, and judge each value by cost per completed task.